Sometimes Claude keeps working in Claude Code when it should have stopped, and the turn finally closes with a warning about too many consecutive blocks. The cause is a `Stop` hook, a user-defined command that can keep Claude from ending its turn, blocking again and again. Claude Code allows eight straight blocks without an intervening tool call from Claude and then overrides the hook. This limit is the Stop hook block cap.